**Where does Claude's CMS Coverage connector actually get its data? And am I agreeing to anything when I connect it?**

The data comes straight from the official repository of the Centers for Medicare & Medicaid Services (CMS). The connector talks to the CMS Coverage API v1 and retrieves structured data: policy documents, contractor information, billing codes, medical necessity criteria, and revision histories for Medicare Part B coverage. Part A inpatient coverage and Part D formularies are not part of it.

On your second question, yes. Some of what the server returns may be governed by third-party license agreements, and by connecting to it you agree to abide by whichever agreements apply.